**Q: We personalize answers by putting the customer's name and recent orders at the top of the system prompt, above our cached returns policy. Now each new customer triggers a cache write. The policy hasn't changed, so why isn't the Claude API reusing it?**

The name and orders have become part of the prefix, meaning the text from the start of the request through the block marked with `cache_control`. The API reads the prompt cache only when that prefix is exactly the same as before. If any text in it differs, the API writes a new prefix. Every customer has a different name and order history, so the policy can't be reused from one customer to the next. Move those details after the marker, next to the question.